**`unknown` as a preserved thinking pattern**

`unknown` with kind `blocks_removed` or `blocks_replaced` has two possible meanings in the Claude API's preserved thinking diagnosis, which explains why replayed `thinking` blocks failed against a changed history. Either the history was shortened in a way that the API names no more specifically, or several edits occurred at once. Read the attribution lines from the request diff script `prefix_diff.py`, such as `messages[i..j] removed`, then apply the fix for truncation or compaction.